**Where privacy answers for the API, Console, Team and Enterprise plans are grouped**

Someone who uses Anthropic's API or the Console, or whose organization is on a Team or Enterprise plan, can find the privacy articles for those products gathered in one place. Questions such as "Is my data used for model training?" and "How long do you store my organization's data?" appear there as article titles. That group of 30 articles is on privacy.claude.com, the Anthropic Privacy Center, under the collection name "Commercial Customers".